**Q: Our product spec says the assistant "must support function calling." I searched Claude Platform for a feature by that name and kept landing on something else. Does Claude have it?**

It does. On Claude Platform the feature is named tool use, and function calling is a second name for the same thing, so that requirement is covered. Tool use lets Claude call functions from two origins: ones your team defines and ones Anthropic provides, such as the web search tool. This is the mechanism for connecting Claude to external tools and APIs. If your assistant needs data from one of your own services, you define a function for it, and Claude can call it during a conversation.